**Listing one part of a memory store on Amazon Bedrock**

Every memory in a memory store has a path, and a listing can be narrowed to the paths that begin a certain way, for example everything under `/notes/`. With no such filter, the beta List Memories endpoint of the Claude API on Amazon Bedrock covers the entire store. The filter is the optional `path_prefix` query parameter. Keep secrets and personally identifiable information out of it, because whatever it contains becomes part of the request URL.